**Q: One of our devs hit her spend limit on Claude Enterprise and is locked out. If I switch her to "unlimited," is the extra usage covered by the plan?**

No. Owners on Claude Enterprise can set a spend limit to "unlimited," but all consumption is still billed. The setting lifts the cap and leaves the charges in place.

The lockout itself is expected behavior. When a user on a consumption seat reaches their limit, they can't use Claude or Claude Code until one of two things happens: the next billing period begins, or an admin increases their limit. To get her working again now, raise her limit to a higher amount.